**`response.content` and `response.usage` in a Skills response (Python SDK, beta)**

`response.content` holds the content blocks returned by `client.beta.messages.create`, and `response.usage` holds the token counts. The Claude Cookbook Skills tutorial (October 14, 2025) prints `content.text` for `"text"` blocks. For `"tool_use"` blocks it prints `content.name` and the first 200 characters of `content.input`. Usage is read from `input_tokens` and `output_tokens`.

```python
for content in excel_response.content:
    if content.type == "text":
        print(content.text)
    elif content.type == "tool_use":
        print(f"\n🔧 Tool: {content.name}")
        if hasattr(content, "input"):
            print(f" Input preview: {str(content.input)[:200]}...")
print(f" Input: {excel_response.usage.input_tokens}")
print(f" Output: {excel_response.usage.output_tokens}")
```